**We can pay for about half of the planned combination runs. My instinct is to drop the extra models and keep all the tweaks. Sound right?**

Reverse it. At this stage of a measured latency search for a Claude API workload, sets of changes (combinations) run on each configuration carried forward, a configuration being one setting of model, effort and thinking. When the measuring budget falls short, the changes are trimmed first. Keep those with the largest measured effects, plus any that moved the second wait, the additional wait measure you may be holding a limit on. Configurations are cut only after that, and you keep the best one for each of the two results: fastest at no more than today's cost, and fastest within the cost limit.